Themes drawn from research data can be cross-referenced with what users actually complain about and ask for, and the data itself can be supplemented with support tickets, feature requests and NPS responses. Claude is told to do both when it runs the `/research-synthesis` skill from Anthropic's Design plugin, on the condition that a user feedback connector is connected. The skill file marks that connector with the placeholder `~~user feedback`.